Before a TypeScript team writes file-management code for the Claude API, two checks matter: the platform must not be Amazon Bedrock or Google Vertex AI, which lack the Files API, and the installed `@anthropic-ai/sdk` must be 0.119.0 or later. With both met, the team sends no beta header, since the Files API has left beta. Listing, inspecting, deleting and downloading are then done through `list`, `retrieveMetadata`, `delete` and `download` on `client.files`.

```typescript
import Anthropic from "@anthropic-ai/sdk";

const client = new Anthropic(); // no beta header
const meta = await client.files.retrieveMetadata("file_011CNha8iCJcU1wXNR6q4V8w");
console.log(meta.filename);
```